**Where did my eval output go after adding `--json`?**

*I added `--json` to `claude plugin eval` in Claude Code, and now there's no progress and no summary table. One case scores low and I can't see why.*

That silence is by design. `--json [path]` makes the run quiet, with no progress lines or summary table. On its own it prints the result document to stdout. Given a path ending in `.json`, it writes the document there:

```bash
claude plugin eval . --json results.json
```

Place the target (`.`) before `--json`, because the option would read a following target as its path.

To find out why the case scored low, run it locally without `--json`. The per-run progress and grader lines then print.